"Just switch on the free version for a month," says the director at a regional electric utility, whose developers want to test whether the Claude API can sort incoming outage reports. One developer spends an afternoon hunting for a button that starts a trial period.

No such button exists. Anthropic offers neither a free tier nor a self-serve trial of the Claude API, and new accounts arrive without free credits. A trial is something to ask about: organizations evaluating the Claude API for enterprise use can contact the sales team at claude.com/contact-sales. The utility's evaluation fits that description, so the developer sends the inquiry there. If the team would rather begin right away, it can buy credits on the Claude Console's Billing page (`platform.claude.com/spending/billing`), where the minimum purchase is $5 USD.